**Recoloring the prompt accent and error text from a plugin**

To change just the prompt accent and the error text in Claude Code while building on the dark preset, a plugin can ship a small JSON theme in its `themes/` folder. The preset goes in `base`, the new colors go in `overrides` under the keys `claude` and `error`, and the label for the `/theme` picker goes in `name`. The file `themes/dracula.json` does exactly this:

```json
{"name": "Dracula", "base": "dark", "overrides": {"claude": "#bd93f9", "error": "#ff5555"}}
```